**Q: My Claude support chatbot can only repeat what's in its prompt. How do I get it to actually do things, like produce an insurance quote for a customer?**

Use client-side tool use in the Claude API. It lets Claude take actions and retrieve information dynamically: you describe functions that your application can run, Claude signals when it wants one used, and your code carries out the work. Generating a quote is a typical case.

Begin by listing the external tools or APIs that the prompt should use, before writing any definitions. Anthropic's car insurance chatbot example, written in Python on `claude-opus-5-6`, starts with a single item on that list: a tool named `get_quote` for calculating the quote. Each tool on your list then becomes a definition that you pass in the `tools` parameter of `messages.create`.